**Rejecting a tool call that waits for your decision (Python)**

To turn down a tool call that Claude Managed Agents (beta) marked with an `evaluated_permission` of `ask`, send the session an event that names the call and sets `result` to `"deny"`:

```python
client.beta.sessions.events.send(
    session.id,
    events=[{"type": "user.tool_confirmation", "tool_use_id": event.id, "result": "deny"}],
)
```

Here `event` is the tool call event read from the stream. Swapping in `"allow"` approves the call instead. An approved custom tool isn't run for you, so run it yourself and follow up with `user.custom_tool_result`. The event type that delivers either decision is `user.tool_confirmation`.